Routine output from a Claude agent may look different after new safety wording enters its system prompt, including on jobs where no money moves. Anthropic flags this possibility for its "Payments, account numbers, and financial records" block, a passage with rules on account numbers, check claims, report figures, payments and messages sent in a person's name. Because ordinary work can be affected, developers should test the block against the tasks their own agent actually performs and review how Claude handles them.